**Questions a revenue operations team might ask about Clarify's Claude plugin**

*What everyday CRM work does it cover?*
Clarify's listing in the Claude marketplace says that, through conversation, users can retrieve, create and update records in their CRM (customer relationship management system), analyze the pipeline and generate insights. Queries about deals, companies, people and meetings can be made without moving to another app.

*Does it reach beyond individual records to the structure of the CRM?*
The plugin has tools for custom objects and for fields. Custom objects are served by `create-custom-object` and `update-custom-object`. Fields are served by `create-or-update-fields` and `delete-fields`.

*Can it be used to set up automation?*
Users can build and configure Clarify Agents from Claude. The listing's claim is that doing so can automate a user's entire GTM motion, where GTM stands for go-to-market. Three tools deal with agents: `create-or-update-agent`, `get-agents` and `delete-agent`.

*How current is the data that comes back?*
According to the listing, a user's Clarify data is retrieved in real time.

*What happens to permissions?*
The same sentence of the listing addresses this point. In full it reads: "Your Clarify data is retrieved in real-time, and permissions are respected."